**How Claude Code gained web access in spring 2025**

Searching the web became something Claude could do in Claude Code on May 8, 2025, with version 0.2.105. Two steps preceded it. From April 17, 2025, Claude could use network commands such as curl and run several web queries in parallel, thanks to version 0.2.70. Viewing a URL pasted in by the user came first, on April 2, 2025, through the web fetch tool in version 0.2.53.